**Q: Claude's `path` argument passes my schema check as a string. That's enough before my Python `write_file` tool writes to disk, isn't it?**

It isn't. A path in a Claude API tool input is untrusted model output, and schema validation doesn't check where it points. Resolve it against a project root and reject anything outside, which catches escapes through `..`, absolute paths and symlinks.

```python
from pathlib import Path

ROOT = Path.cwd().resolve()

for block in tool_uses:
    args = block.input  # schema-check this first
    target = (ROOT / args["path"]).resolve()
    if not target.is_relative_to(ROOT):
        tool_results.append({"type": "tool_result", "tool_use_id": block.id,
                             "is_error": True,
                             "content": "path escapes the project root"})
        continue
    tool_results.append({"type": "tool_result", "tool_use_id": block.id,
                         "content": run_tool(block.name, {**args, "path": str(target)})})
```

`run_tool` is your own dispatcher. Accepted paths reach it as the resolved `str(target)`.